A consultant, Wen, juggles a personal claude.ai login and one from a client. She wants to bring Claude's cloud work down to her laptop, where her checkout has half-finished edits, and she wonders what to sort out beforehand.

Teleport, the Claude Code feature that pulls a cloud session into a terminal with `claude --teleport`, has two requirements that concern her. The first is a clean git state. Wen can commit her changes before she begins, or she can stash them when Teleport prompts her.

The second is the account. Her CLI has to be authenticated to the same claude.ai account that was used in the cloud session. If the session ran under the client's login, she signs in with that login before teleporting.